Content blocks of more than one type can appear in a Claude API response, `thinking` and `text` among them, so code that wants the reply as a string should filter by type. It also needs a fallback for a response without any text block. Python's `next`, given a generator over the Anthropic Python SDK's `response.content` and `""` as the default, returns the first text block's text or an empty string.

```python
def first_text(response):
    return next(
        (b.text for b in response.content if b.type == "text"), ""
    )
```